A company with a network-troubleshooting agent built its eval harness long ago, and its run folders follow an in-house structure holding raw content blocks and token usage. The team wants trend charts and side-by-side transcripts, and is debating whether to restructure all the old output or build a viewer from scratch.

The full report viewer from the claude-api skill's eval hill-climbing workflow, `build-report.mjs`, can render a differently shaped run directory through a small adapter, typically a few dozen lines, written to the report schema that ships with the skill. The adapter does three jobs. It assembles `Turn[]`, the conversation turns, from the raw content blocks. It computes `RepResult.perf`, the performance figures, from `usage`. It also declares the team's metrics. That is handed directly to `render()`. Adapters are a full-viewer feature, outside the lite builder `build-report-lite.mjs`.